**Calling Claude Sonnet 5.6 through Bedrock InvokeModel. Where does the beta value for per-message effort go? I was looking for a header.**

With InvokeModel it belongs in the request body, inside the `anthropic_beta` array:

```json
{
  "anthropic_beta": ["mid-conversation-output-config-2026-07-01"]
}
```

The `effort` itself is set through `output_config` on a system message. Claude Sonnet 5.6 is supported on this route, along with Claude Opus 5.6, Opus 5.5, Fable 5.2, Fable 5.1 and Mythos 5.2.

Claude in Amazon Bedrock has its own, shorter list for this beta: Claude Fable 5.1, Mythos 5.1 and Opus 5.5. Only Fable 5.1 and Opus 5.5 appear on both lists, and Mythos 5.1 is absent from the InvokeModel one.